# How to create an RBAC Group with the Claude API

An RBAC Group (RBAC stands for role-based access control) is a named group in a Claude Enterprise tenant. The Claude API creates one through `POST /v1/organizations/rbac_groups`. Only Claude Enterprise organizations have access to the RBAC Groups API, so confirm the organization's plan before writing any code.

**1. Pick a name.** The request body takes a single parameter, `name`. It is a string with a minimum length of 1 and a maximum length of 255 characters.

**2. Set the headers.** The endpoint accepts an `anthropic-version` header, which is a string and is optional. The request below sends it with the value `2026-10-21`, declares a JSON body, and passes the key held in the `ANTHROPIC_API_KEY` environment variable as a bearer token.

**3. Send the request.** This curl command creates a group called "Engineering":

```bash
curl https://api.anthropic.com/v1/organizations/rbac_groups \
    -H 'Content-Type: application/json' \
    -H 'anthropic-version: 2026-10-21' \
    -H "Authorization: Bearer $ANTHROPIC_API_KEY" \
    -d '{
          "name": "Engineering"
        }'
```

**4. Read the identifiers.** A successful call answers with HTTP status 200 and the new group as JSON. The group's own identifier is in `id` and looks like `rbac_group_012rppKaSVsmTo6NqRDXQXNF`. Roles attached to the group are listed in `role_ids`, where an entry looks like `rbac_role_016J8xVtKpDq3Wy9ZmN2hR4s`. In these sample values the two prefixes, `rbac_group_` and `rbac_role_`, show which kind of object each ID refers to.